An authorization server with no `registration_endpoint` gives Claude no way to register itself as a client, which means the server doesn't support Dynamic Client Registration (DCR). A connector developer can fix this by adding the endpoint. Two alternatives leave the endpoint out. One is letting Claude identify itself with a Client ID Metadata Document (CIMD). The other, ruled out for listings that match customer-entered URLs with a URL pattern, is Anthropic-held client credentials, the authentication type named `oauth_anthropic_creds`.